A thread is the part of a redesigned Claude project that does the work, and what it does depends on the material available. With repositories connected, a thread opens pull requests and runs the user's tests. With documents, it reads them and drafts. Anthropic, which launched redesigned projects in beta in Claude Code on September 17, 2026, also says that Claude checks in and follows through on work.